`/plan` in Claude Code gained an optional description argument in version 2.1.72, released March 10, 2026. When given a description, the command entered plan mode and started immediately. The text after the command name describes the task:

```
/plan fix the auth bug
```

Because the argument is optional, `/plan` did not require it.